**Usage-tier spend cap in Anthropic PHP SDK 0.59.0**

The usage-tier spend cap of a Console organization began to be returned as a spend limit in version 0.59.0 of the Anthropic PHP SDK, released on 2026-10-15. That spend limit is read-only. A related change followed in version 1.0.0 (2026-10-21), which added the `usage_tier` scope type to listing spend limits.